**If I leave `scope` out of my `wag` credential in Claude Managed Agents, does the agent just get full access?**

Don't count on it. For workload authorization grants, the by-request Claude API beta that lets an agent call an OAuth-protected MCP server as itself, `scope` is an optional field. Without it, the MCP server's authorization server does one of two things: it applies its default scope, or it refuses the request.

When you do set the field, give it the OAuth scopes to request, such as `"scope": "tickets:read"`. Separate several scopes with spaces. The value is only a request, because the authorization server determines which scopes to grant. The MCP server's documentation tells you whether to set the field.